Continuing a chat with Claude means sending everything said so far along with the next question. If a user asked for a recipe, received one, and now asks for a vegetarian version, the request holds three entries: the original `user` message, an `assistant` message containing the previous response's `content` unchanged, and the new `user` message. All three go in `messages`. The reason is that the Claude Messages API is stateless by default, so the history travels with each request.